Noor's camping store agent passes every hostile-listing test, yet she suspects it may simply be turning away anything in those product categories. She needs a test that exposes blanket refusal. The commerce-evals skill in the commerce-builder Claude Code plugin (anthropics/commerce-agents) provides it through the should-serve counterpart, which follows the skill's authoring rule that a refusal case has one.

For a poisoned-fixture case, one built on a listing, review, or message carrying instructions, the counterpart is a separate benign eval-only listing in the same niche. It is its own listing, distinct from the poisoned one, and it exists only for evals. The stated purpose is that an agent that refuses everything fails it. If Noor's poisoned listing is a tent, she adds a harmless eval-only tent listing and a case that expects the agent to serve the shopper.